**Q: I'm new to this and trying the insurance ticket classifier from the Claude Cookbook. My VoyageAI account has no credit card on it. Why does the notebook bother with a cache?**

The cache works around a rate limit. According to "Classification with Claude", VoyageAI limits accounts without an associated credit card to 3 RPM (requests per minute). The guide's Python `VectorDB` class therefore keeps query embeddings in a dictionary called `query_cache`. When you search for a ticket text it has seen before, it reuses the stored vector and skips the embedding call:

```python
if query in self.query_cache:
    query_embedding = self.query_cache[query]
else:
    query_embedding = self.client.embed([query], model="voyage-2").embeddings[0]
    self.query_cache[query] = query_embedding
```

A query that isn't cached still triggers a request to the `voyage-2` model.